**Q: What is `anthropic-workspace-id` for? I spotted it in a Claude client config I inherited and wondered whether I can delete it.**

Check your API key before removing it. That header names the workspace when the key is not scoped to one workspace. In the Claude API TypeScript SDK (`@anthropic-ai/sdk`), it is set through the `defaultHeaders` option of the client constructor, with a workspace id of the form `wrkspc_...` as the value:

```typescript
import Anthropic from "@anthropic-ai/sdk";

const client = new Anthropic({
  defaultHeaders: { "anthropic-workspace-id": "wrkspc_..." },
});
```

If the key in your inherited project isn't limited to a single workspace, this header is how the client says which workspace it means, so keep it and confirm that the id is the one you intend.